Yusuf works on Linux and runs commands in Claude Code's sandbox that send a token, read from a credentials file, to an outside service. He would like those requests to carry the real token while the commands themselves handle only a stand-in. His teammate on a Mac asks whether the same setup works for her.

Claude Code 2.1.221 added `mode: "mask"` for sandbox credential files on Linux and WSL. Sandboxed commands read a sentinel copy, a placeholder version of the file. The sentinel can replace the whole file or just the spans captured by an `extract` regex. The sandbox proxy then substitutes the real value on egress, as traffic leaves the sandbox.

His teammate gets a different result: on macOS, file masking falls back to `deny`.